**What `mcp__ide__getDiagnostics` returns in JetBrains IDEs**

`mcp__ide__getDiagnostics` is a read-only tool from the local `ide` MCP server that the Claude Code JetBrains plugin runs. It returns the IDE's inspection diagnostics, meaning the errors and warnings shown in the editor. Each call covers one file. That file is the one Claude specifies, or the file in your active editor when Claude doesn't specify one.